**How many statuses can a workflow run report in Claude Managed Agents, and can I trust each change to be announced?**

Three status events exist for sessions whose agent has dynamic workflows turned on (Claude Managed Agents is in beta), and all include `workflow_run_id`:

- `workflow_run.status_running`: the run is running.
- `workflow_run.status_idle`: the run was paused, for example at the session's budget.
- `workflow_run.status_ended`: the run ended. It adds `result`, whose `type` says how it ended (`Result` and `Type` in C# and Go).

Interrupts are where announcements can go missing. A pause after an interrupt might not send `workflow_run.status_idle`, and a resume after an interrupt might not send `workflow_run.status_running`.